A "clear history" button in a market-research app deletes the customer's Claude Managed Agents session. When Anthropic reports a flagged message from one of those sessions, the developer realizes that a single click could remove what the reviewers need to read.

The risk is real. Deleting a session permanently deletes its events, and for a flagged Claude Managed Agents message those events are how you see what the session did. Under Enterprise Frontier Safeguards (beta), where such a report is called a Safety Case, Anthropic recommends keeping the session until you respond. The developer can hold back deletion for any session that an open Safety Case points to.

Transcripts, the records of flagged messages, don't last forever either. They expire, so the team should save the ones it needs.